**Q: There's a `claude-lock.json` in the repo I inherited, next to some Claude Managed Agents definitions. What is it, and can I just tweak the agent through the API?**

That file belongs to `ant apply`, the `ant` CLI command that keeps agents, environments and skills as version-controlled files. When it syncs an agent's file, it records the agent ID in `claude-lock.json`, so each run can load that ID and create a session.

Avoid tweaking such an agent through the API. An update made outside the files makes the next `ant apply` refuse to run. Edit the agent's file and re-run the command instead.

The same CLI also drives the API from the shell, with `--transform` and `@file` inlining. Managed Agents is in beta.